Will a shop run out of a mug before the reorder arrives? Answering that takes a product lookup, some reasoning, a supplier lookup and more reasoning. A small agent on the Claude API can do this with only a `get_record` tool, thinking between calls and carrying its reasoning into later turns. With a Claude API credential and the SDK for your programming language, you can build that agent by following the Anthropic tutorial called "Build an agent that thinks across tool calls," which works with invented stock records.